**Moving centrally deployed settings on Windows machines**

Rosalind administers Windows laptops for an engineering firm. Her deployment script, written in 2025, copies a file of company-wide Claude Code settings into a folder under ProgramData. While reviewing old scripts, she wonders whether that location is still the right target.

The file is Claude Code's managed settings file, the one that administrators deploy. Claude Code 2.1.2, released January 9, 2026, deprecated the Windows path that her script uses and said that administrators should migrate to a path under Program Files:

```text
Deprecated: C:\ProgramData\ClaudeCode\managed-settings.json
Migrate to: C:\Program Files\ClaudeCode\managed-settings.json
```

The file name, `managed-settings.json`, and the `ClaudeCode` folder name are the same in both paths. Only the parent differs. Rosalind updates her script so that it places the file in `C:\Program Files\ClaudeCode\`. The deprecation concerned the Windows path.